A museum's audio-guide team has an agent write tour scripts. When a developer adds the code for listing one session's files, the editor flags the filter argument as unknown, although the spelling is right.

The installed SDK is the thing to check. In Claude Managed Agents (beta), a session's files are listed through the Files API with the `scope_id` filter, and older SDK versions don't type that parameter. The minimum versions are:

- TypeScript: `@anthropic-ai/sdk` >= 0.88.0
- Python: `anthropic` >= 0.92.0

After upgrading, this TypeScript call uses a typed `scope_id`:

```ts
for await (const f of client.beta.files.list({
  scope_id: session.id,
  betas: ["managed-agents-2026-04-01"],
})) {
  console.log(f.filename);
}
```

Upgrading doesn't remove the need for `betas`. The filter requires the `managed-agents-2026-04-01` header, and `client.beta.files` does not add it.